**Q: I was going to put `f.read()` straight into the `data` field of my Claude image block. That's fine, right?**

Not quite: in a Claude API base64 image block, `data` holds a base64-encoded string, and the raw file bytes are not that. In Python, the conversion has three steps. Open the file in binary mode (`"rb"`), encode the bytes with `base64.standard_b64encode`, and call `.decode("utf-8")` to turn the result into a string.

```python
import base64

with open("image.png", "rb") as f:
    image_data = base64.standard_b64encode(f.read()).decode("utf-8")

block = {
    "type": "image",
    "source": {"type": "base64", "media_type": "image/png", "data": image_data}
}
```

Add `block` to the `content` list of a user message, next to a text block with your question, and send it with the Python SDK's `client.messages.create`.